To keep a prototype small, a startup's lone engineer wrote only the few callback methods he cared about and skipped the rest. Now his Linux video application fails with a terse message about a method call.

The message is "pure virtual method called". For a Zoom Video SDK for Linux application, the Zoom plugin's "Common Build Errors" guide names the cause: missing implementations of `IZoomVideoSDKDelegate` methods, the SDK's delegate methods that the application implements. The plugin's solution reads: "Implement ALL delegate methods (even empty stubs)." A stub is a method with nothing in its body, so the engineer doesn't need real logic for the methods he has no use for, but each one has to be implemented. The guide, part of a partner-built Claude plugin in Anthropic's knowledge-work-plugins repository, lists this entry under compiler errors.